**Q: When my Claude Managed Agents session wants to call one of my own tools, what do I see in the event list?**

You see an `agent.custom_tool_use` event, which the beta Managed Agents API emits whenever the agent calls a custom tool. It is among the events returned by `GET /v1/sessions/{session_id}/events`, and you can filter for it with the `types[]` query parameter.

The event carries `id` (its identifier), `name` (the custom tool being called), `input` (a map of the call's input parameters) and `processed_at` (a date-time for when the tool use was processed). Three more fields are optional. `evaluated_permission` holds the server's permission decision (`allow`, `ask` or `deny`), `evaluation` tells you which permission policy produced that decision, and `session_thread_id` is set when the event was cross-posted from a subagent's thread.